**Is there a flag that points `drop_block_probe.py` at Vertex AI so I can measure dropped thinking there?**

The probe can't do that job. It is first-party only, authenticating against `/v1/messages` with an Anthropic API key or auth token, and it cannot replay captured conversations from Google Cloud Vertex AI or Amazon Bedrock. To measure preserved thinking on either platform, send the requests with the account's own client and read `input_transformations` in the responses, where a dropped block is reported. Platforms that offer these betas use the same names but take them differently, so check how yours accepts `thinking-binding-controls-2026-08-01` instead of assuming it matches the Claude API.